**Which edge cases should a `source.client` rule handle before I ship it?**

Plan for three in your Inference hooks server (Claude Enterprise organizations only). First, the value can be `null` or absent for any app, a mobile app included, and for connection tests, scripts, and scheduled runs, so set a default policy. Second, new values might appear; treat an unrecognized one as `null`. Third, a user controlling a session on their computer from a phone can show the computer's value, such as `"cli"`. In Python:

```python
client = body["source"].get("client")
if client not in ("mobile", "desktop", "web", "cli", "ide"):
    client = None  # default policy
```